**Covering Python and Pydantic versions in the Anthropic Python SDK's tests**

The anthropic-sdk-python repository checks its code at both ends of its supported Python range and under both major Pydantic versions. Pydantic v2 is exercised on the oldest and newest Python. Pydantic v1 cannot run on the newest, so its pass happens only on the oldest. The newest Python additionally gets the MCP tests, run against `mcp>=2`. A contributor who wants a single version rather than the whole matrix sets `UV_PYTHON`. The script that does all of this is `./scripts/test`.